The Orion plugin for Claude, which links Claude to Orion Connect portfolio accounting and the Redtail CRM, is built for three groups: advisors, advisory teams and operations staff. Orion describes these users as people who want "less time assembling information and more time advising." According to Orion, they can simply ask Claude instead of pulling reports, cross-referencing systems and reconstructing context before every client touchpoint.